**Making "I have not seen it" mean something**

"I have not seen any document on [topic] in the [N] documents reviewed" is meaningful under one condition only: each reviewed document has been logged. That point is made by the internal-investigation skill in the employment-legal plugin of Anthropic's claude-for-legal repository, which offers the report it produces after a document batch as its reply to the question of "missed needles." According to the skill, an attorney can read the written criteria for pulling documents, see the ratio of surfaced to reviewed items, and open the complete document log whenever needed.